Bookmarks in a sailing club's regatta planner point to a notice of race kept in a Claude project. After the organizer saves a correction, the bookmark yields `No file is found with the provided id.`, and the planner announces that the document was lost.

It may well still exist. In the Claude Compliance API, that 404 `not_found_error` body belongs to `claude_proj_file_...` IDs, and each save gives such a file a new ID. An ID captured before the last save usually fails even though the file remains. The planner should look up the current ID by listing the project's attachments:

```text
GET /v1/compliance/apps/projects/{project_id}/attachments
```

Keeping the project ID with each bookmark makes that lookup possible. The same body also appears when the file was deleted or isn't in an organization the key can read.